Priya runs the front desk at a veterinary clinic and solders on weekends. She has flashed the desk pet firmware from Anthropic's claude-desktop-buddy GitHub repository onto an M5StickC Plus, and she wants an animal on the screen without drawing one herself. The desk pet is an ESP32 device that lives off permission approvals and interaction with Claude.

The repository already includes a character she can use. Bufo, a frog, lives in the `characters/bufo` folder and is provided as one example of a character pack, meaning a folder of GIFs together with a manifest that maps them to the pet's states. Since the pack comes complete, Priya can drag the `characters/bufo` folder onto the Hardware Buddy window to install the frog.